Lena runs the MCP Inspector's web client on her laptop and tests a remote MCP server that delivers events by webhook. The server cannot reach her machine directly, so she has started a tunnel that gives her a public URL. The Inspector now needs to know that address.

The web-only flag `--webhook-public-address <url>` sets the public base URL at which MCP servers reach the Inspector's Events webhook receiver, usually a tunnel that you run yourself:

```bash
mcp-inspector --webhook-public-address https://tunnel.example.com
```

The Inspector appends `/webhooks/events` unless the value already ends in it, so this command yields `https://tunnel.example.com/webhooks/events`. If Lena's shell still exports an older address in the `MCP_WEBHOOK_PUBLIC_ADDRESS` environment variable, the flag wins over it. The CLI and TUI clients do not have this flag.